`error.details.error_code` separates the two kinds of 503 that the Compliance API's Security posture endpoint returns. A 503 `overloaded_error` with the code `posture_evaluation_failed` means that the result could not be produced: wait for `retry-after`, then retry, and contact Anthropic support once if the error recurs for one organization on later runs. A 503 without an `error_code` is a temporary failure, like a 504 `timeout_error`, and both are retried with exponential backoff.